**We keep Chat and Cowork unified off. Do research sites, SSH, the Reviewer, and viewers in Claude Science need special handling for us?**

They behave exactly as they do for organizations with zero data retention for Claude Code, which also use Claude Science (beta) in Cowork. For sites like PubMed, an Owner enables **Allow network egress**, then adds them from **Science sites**; Claude can then send them data, and some can pass it on. For SSH, use **Science** > **Add compute** under **Remote compute** in the desktop app. The Reviewer needs a new task in desktop app version 19.56994.0 or later, started with **Review** in the side panel after Claude has used Claude Science; auto-review doesn't run. Interactive viewers work in Cowork.